Owen, a data analyst at an insurance broker, times agent jobs by subtracting timestamps. One job looks like it took all afternoon, though he suspects it mostly sat waiting for a person to reply.

The session object in Claude Managed Agents (beta API), as returned by Create Session (`POST /v1/sessions`), separates the two measures in `stats`:

- `active_seconds` is the cumulative time spent in `running` status, when the agent is actively executing. Idle time is excluded.
- `duration_seconds` is the elapsed time since session creation. For terminated sessions it is frozen at the final update.

```json
"stats": { "active_seconds": 420.5, "duration_seconds": 14400.0 }
```

Both fields are optional. With concurrent threads, `stats.active_seconds` sums each thread's own active time, whereas `usage.active_seconds` counts overlapping activity once and is the duration on which runtime cost is priced.